**Q: We keep an `availableModels` list in our Claude Code managed settings. How do I keep a brand-new model release from becoming usable before we've approved it?**

Use the `availableModelsMatch` managed setting, which Claude Code 2.1.283 (September 25, 2026) added. When it is set to `"exact"`, each entry in `availableModels` allows only the model version that the entry names. A new release therefore stays blocked until an administrator adds it to the list.

```json
{
  "availableModelsMatch": "exact"
}
```

This setting belongs in managed settings alongside `availableModels`, since it controls how the entries of that list are matched. To see whether an installation is recent enough to have it, run `claude --version` and look for 2.1.283 or later.